**Decision guide: what to ask Claude Code for when you are unsure**

The situations below come from Thariq Shihipar of Anthropic, in his July 6, 2026 article "A field guide to Claude Fable 5: Finding your unknowns." By unknowns he means the gap between what you have given Claude and the real constraints of the work.

**If you feel ready to implement,** ask for an implementation plan and review it. Shihipar tends to do this at that point, with the plan centered on whatever is most likely to change, for instance UX flows, type interfaces or data models. The purpose is to let Claude bring up things he might actually need to alter.

**If you cannot tell which option is good,** ask to be taught. Shihipar hit this while editing the Fable launch video, which looked a bit muted because of color grading. He first tried to have Claude make a few variations to pick from, then realized he had no idea what "good" looked like there. He switched to asking Claude to teach him about color grading to uncover his unknowns.

**If a long session has ended and you are about to merge,** ask for context followed by a quiz. Shihipar finds that diffs alone yield a light understanding, since much of the behavior rests on code paths that already exist. His rule is to merge only after a perfect pass on the quiz.

**If a long-horizon task has come back wrong,** look at your preparation. He says you likely need to put more time into defining your unknowns, or into an implementation plan that lets you and Claude adapt as those unknowns appear.